**Q: Can the content of my prompt to a Claude Managed Agents session be a plain string? I wrote `'content' => 'hello'` in PHP out of habit.**

Wrap it in a block. A prompt goes to the session as a `user.message` event, which in the PHP SDK is an array with two keys: `type`, set to `'user.message'`, and `content`, a list of blocks. A text block has its own `type` of `'text'` plus the `text` itself, hence the doubled brackets:

```php
$message = [
    'type' => 'user.message',
    'content' => [['type' => 'text', 'text' => 'Summarize the repo README']],
];

$client->beta->sessions->events->send($session->id, events: [$message]);
```

The outer brackets on `content` form the list, and the inner ones form the block. Open the session's event stream before sending, since it carries only events that occur after it opens.